An observability engineer collects OpenTelemetry (OTEL) traces from Claude Code. The test runner that Claude launches from the shell emits spans of its own, but they show up as unrelated traces. She has been matching them to Claude's turns by comparing timestamps.

That matching became unnecessary with Claude Code 2.1.97 (April 8, 2026) and 2.1.98 (April 9, 2026). As of those releases, subprocesses started by the Bash tool received a W3C `TRACEPARENT` environment variable, which carries the trace context to the child process. The result is that child-process spans are parented correctly to Claude Code's trace tree. The condition is that OTEL tracing is enabled in Claude Code. With tracing on and one of these versions or a later one installed, her test runner can take its parent from the `TRACEPARENT` variable it inherits.